**Got `transcripts_storage_required` and I've never heard of that setting. What does it want from me?**

It wants one more field in the same request. Under Enterprise Frontier Safeguards (EFS, in beta), the Admin API workspace field `inference_data_privacy.transcripts_storage` sends Transcripts and Safety Cases to your customer-owned bucket. The Claude Console calls it **Safety Case and Transcript storage**.

Set it to type `external`, using the same ID that you give `inference_data_privacy.safeguards_storage`, the field for Sealed Safety Data. The error can come from an attach request or from a Create Workspace request, and in both cases the field belongs in that same request.

Your bucket must be able to receive these files. On Claude Platform, buckets whose role names start with `anthropic-efs-<RoleDigest>-` can, and buckets with fixed role names such as `anthropic-efs-ingest` can't.